Two screens of a fleet-maintenance dashboard stream their output. One logs repairs through a strict tool, meaning a tool whose calls follow a schema. The other renders inspection checklists from JSON output. Both sometimes end in a refusal even though a backup model is set up.

Server-side fallback on the Claude API (beta, header `server-side-fallback-2026-07-01`) has two cases that apply only on a stream, when the requested model or a fallback model is later than Claude 5.5. The API makes no further attempt if the refusal cuts off a strict tool call. It also makes none if the stream has already delivered text and the request has a JSON output format.

The repair log fits the first case and the checklist fits the second. If the team keeps streaming, each screen needs a path for a final refusal after partial output.